**Launching a cloud session with a missing or expired GitHub connection**

If your Claude account has no linked GitHub account, or the link has expired, Claude Code won't launch a cloud session that you start from a local repository with a command such as `/autofix-pr`. Without that connection the repository can't be cloned in the cloud, so Claude Code refuses the launch. The refusal is worded "GitHub isn't connected to your Claude account, so this repository can't be cloned in the cloud", followed by two ways to connect.